**I thought `fallback` blocks were purely a server-side fallback thing. We retry refusals ourselves using the token from `stop_details.resumption`, so can we ignore them?**

You can't. In the Claude API's Resumable Messages beta, a token retry whose `messages` ends in all the turn's complete blocks lets another model take over, and that response opens with a `fallback` block. The same rules cover this retry and server-side fallback:

- Send every complete block back as received.
- Keep the `resumption-2026-10-08` beta header on later requests.
- Don't run skipped tool calls, meaning calls with no result before a `fallback` block in the same `assistant` message.
- When the new model restarts text after the `fallback` block, remove the earlier copy from your display and leave it in `messages`.